**I'd rather not look up whether each repo's default branch is called one thing or another. Can git work out `origin/HEAD` by itself so Claude Code's `/security-review` runs?**

Yes. `/security-review` needs `origin/HEAD`, the local ref recording the remote's default branch, and `--auto` asks the remote which branch that is:

```bash
git fetch origin
git remote set-head origin --auto
```

It can fail in two ways. `error: Cannot determine remote HEAD` means the remote advertises no default branch, because it is empty or its HEAD points at a branch nobody pushed; name the branch explicitly with `git remote set-head origin <default-branch>`. `error: Not a valid ref` means your clone doesn't fetch that branch; widen the refspec first with `git remote set-branches --add origin <branch>` and `git fetch origin`.